Anthropic's Bug Bounty Program has its guidelines defined on the company's HackerOne program page, https://hackerone.com/anthropic. The security policy of the anthropics/anthropic-cli GitHub repository, home of the `ant` CLI for the Claude Platform, gives this location under the heading "Anthropic Bug Bounty" and links to the HackerOne page for the Bug Bounty Program Guidelines.